Detection is the one moment when anyone is paying attention to a defect, according to the claude-for-manufacturing plugin's contract for nonconformance reports (NCRs). For that reason the check for earlier occurrences happens at NCR creation instead of waiting for someone to ask. Matching records, each with a ref, a date, what matched and whether the fix held, go into `related_records`, whose behavior is "Degrades" rather than "Required." The required boolean that accompanies the search is `history_searched`.